The web fetch tool (`web_fetch`) in the Claude API can retrieve a resource that the user identifies by name only, with no URL given. The condition is that the web search tool is enabled as well, because Claude uses search to locate the page first and then fetches it. Resources of this kind include a particular article, a README, a pricing page, or a documentation section.